Class/protocol maps, globals/functions pages and file-level references are the API reference material listed for a guide to Zoom's Meeting SDK on macOS. Alongside them sit documentation pages on getting started, integrating, the start, join and auth paths, default UI, custom UI, service quality and error codes. Both lists appear under the heading "Validation Snapshot" in the Meeting SDK macOS Guide, which ships with the partner-built Zoom plugin for Claude in the GitHub repository anthropics/knowledge-work-plugins.